A marketing-analytics dashboard shows a panel with the second opinions its agent received. After a move to Claude Managed Agents the panel is empty, because the code still scans responses for the blocks it used to parse. The developer also cannot find where to cap the number of consultations.

Both surprises come from how the Managed Agents advisor works. This advisor, a consulting model set in the agent's `multiagent` block, delivers its advice as thread events on the session's event stream. It does not produce the `advisor_tool_result` blocks that the Claude API's beta advisor tool returns, so the dashboard should watch the event stream instead.

As for limits, the Managed Agents advisor has no `max_uses`, `max_tokens` or `caching` options. Those settings from the tool definition have no place in its `{"type": "enabled", "model": ...}` configuration.